While drafting a staff notice, a privacy officer at a home health agency writes, "Don't post patient details in the three channels where the assistant answers questions." The wording is too narrow for Claude Tag, the Claude app that works in Slack channels.

By default, Claude's keyword search reaches every public channel in the connected Slack workspace, including channels it hasn't been added to and channels where it never responds. Claude Tag is not covered by Anthropic's Business Associate Agreement, so protected health information (PHI) can't be placed anywhere Claude can read.

Her notice should state two rules. Keep PHI out of every public channel in the connected workspace, whether or not Claude responds there. Keep PHI out of any private channel Claude has been invited to as well, because an invitation lets Claude read that channel.